**Q: We want one Claude Tag Bundle usable all over our Slack. A colleague says attaching it to the workspace covers every channel, so we don't need a call per channel. Is she right?**

She is. Attach Bundle in the Claude Tag API attaches a Bundle, which holds things such as Plugins, repositories, credentials, and domains, to either a Slack channel or a Slack workspace:

```
POST /v1/organizations/claude_tag/bundles/{bundle_id}/targets
```

A Bundle attached to a workspace can be used in the workspace and in every channel in it, so a single attachment reaches all of them. The workspace must already be set up when you make the request. The same endpoint handles attachment to an individual channel.